# The testdino-runs Skill: Scope and Tools

TestDino publishes plugins that connect Playwright, CI/CD and AI coding agents to test data through the TestDino MCP server. Its plugin in the GitHub repository anthropics/claude-plugins-community contains a skill named testdino-runs, a written set of instructions at `testdino/skills/testdino-runs/SKILL.md` that tells Claude when and how to use TestDino tools on automated test results.

The skill applies to four kinds of work. It is meant for inspecting automated test runs, for listing tests that failed or are flaky, for debugging a failing testcase with historical context, and for filtering runs. A flaky test is one whose result is inconsistent from run to run.

Five TestDino tools fall within the skill: `list_testruns`, `get_run_details`, `list_testcase`, `get_testcase_details` and `debug_testcase`. A sixth tool, `health`, is absent from that list but appears in the skill's preferred flow. Its role is preparatory. The skill directs Claude to call `health` at the start of a session when the project is still ambiguous, or whenever the `projectId`, the identifier of a TestDino project, is not known. According to the plugin's README, a `health` call should return the user's identity, the connector scope and the `projectId` values that can be used in follow-up prompts.

The skill also gives four examples of requests that suit it, in these words:

- "show failed runs on a branch"
- "inspect flaky tests"
- "summarize one test run"
- "debug a failing testcase with history"

These examples range from a view over several runs, through a summary of a single run, to the record of one failing test over time.